Ultrareview in Claude Code, started with `/code-review ultra` or `claude ultrareview`, has a fallback for a missing merge-base, the commit that your branch shares with its base branch. On a clone that Claude Code can verify is complete and that has at least one branch, it reviews every tracked file instead of refusing. The fallback doesn't apply when Claude Code can't verify that the clone is complete, or in a repository where it can't diff every tracked file. In those two cases you see the `Could not find merge-base` refusal.